`model` is written as an object rather than a plain string in the Field monitor quickstart for Claude Managed Agents. Inside the `agent.md` frontmatter it has two nested keys: `id` names the model, `claude-opus-5-6`, and `effort` sets the effort level, `low`.

```yaml
model:
  id: claude-opus-5-6
  effort: low
```